Organizing a speaker lineup for a developer conference, the engineer who built its event-management tool wants to know whose writing people are talking about right now. Her gut-feel shortlist hasn't changed in a year.

Field monitor, a Claude Managed Agents quickstart that produces a weekly digest on a technical topic, includes a "who to follow" delta. This is a list of the people whose posts drove the most discussion during the lookback window, which defaults to 7 days. The prompt gives three measures for it: HN points, citations and RT velocity. It is step 4 of the agent's workflow, and the prompt says to list these people separately from the theme clusters. She can read the names each week without digging through the topic write-ups to find them.